**Repeated `schema_enforcement_failed` on retry**

`schema_enforcement_failed` appearing a second time for the same Claude API structured outputs request (models later than Claude 5.5) is the cue to compare your prompt with your schema. Check that both ask for the same keys and values. If they agree, don't drop the request: log it or send it to a person. Further resends might not help, because the input may lack a value the schema requires, or may be a case the schema can't express.